A publishing tool submits overnight batches that translate long manuals, and every request allows up to 200,000 tokens of output. The job ran on Claude Opus 4.8. With the model changed to Claude Opus 5.6, the requests return errors, although the header for long output is still attached.

The job relied on extended batch output, which the `output-300k-2026-03-24` beta header enables on Claude Opus 4.8 by raising the `max_tokens` cap to 300,000. Claude Opus 5.6 doesn't have extended batch output. A batch request with `max_tokens` above 128,000 returns an error even with that header.

The fix is to request 128,000 tokens or fewer in `max_tokens` (`maxTokens` in the Java and PHP SDKs, `MaxTokens` in C# and Go). Any manual that needs longer output in a single turn should stay on Claude Opus 4.8.